**Changing the `thinking` setting during a Claude tool loop**

The `thinking` setting in the Claude API applies to a whole assistant turn, and a tool loop, with all its calls and results, is one turn. Finish the loop first, then change `thinking` for the next turn. A change made between a tool call and its result returns no error. The API serves that request with thinking off, and it can strip thinking blocks that would leave the turn invalid. Cached messages miss as well. Looking for `thinking` blocks in the response confirms whether the model thought.